**Which corpus the knowledge-wiki demo questions target**

Anyone who wants to run the demo questions and the measured comparison as written should use the document set they were designed for. That set has 8 filings and about 2.8 MB of text, made up of annual reports, proxies, one 10-Q and the deal's 8-Ks. In the knowledge-wiki quickstart from the anthropics/claude-quickstarts repository, where each selectable document set is called a tier, it is the default one and goes by the name `core`.